**Decision guide: choosing summarization techniques for Claude**

The choices below follow the Claude Cookbook guide "Summarization with Claude" (August 2024). Answer each question about your documents, and keep every technique that applies.

**Does the document come from a specialized field?**
If it does, use guided summarization, in which the prompt directs Claude according to the needs of that field. This is the guide's recommendation for domain-specific material, and legal documents are its own running case.

**Is the document long?**
Long documents call for effective, advanced strategies. The guide covers handling documents that go beyond typical token limits, and among its steps for improving results it lists experimenting with different chunking strategies. Chunking means dividing a document into smaller pieces for processing.

**How many examples should the prompt contain?**
Include two or more. The guide states this practice without tying it to a document type or length. It also found multi-shot prompting, which supplies several examples in the prompt, to be a really good first attempt, and suggests incorporating it alongside the advanced techniques to improve performance further.

**What if several answers apply?**
Combine them. A lengthy legal agreement is both domain-specific and long, so it gets a guided prompt, a long-document strategy and at least 2 examples together. The guide's overall position supports this: it calls building a perfect summarization system and its evaluation framework an art, and says that a combination of methods is required to succeed.